`prompt_too_long` tells you that the conversation transcript exceeded the advisor model's context window in a call to the Claude API's advisor tool (beta), which lets an executor model consult that advisor. A second limit-related code, `max_uses_exceeded`, means that the turn has reached the `max_uses` cap set on the tool definition. After the cap is reached, any additional advisor call in the same turn returns that error too. Both codes arrive as the `error_code` of an `advisor_tool_result_error`, and the executor continues without further advice.